**Annotated listing: the request and the block loop of a progress-reporting agent (Claude Python SDK, beta)**

This excerpt comes from Anthropic's example of an agent that notices when Claude has shown the user nothing. The notes follow the code.

```python
response = client.beta.messages.create(
    model="claude-opus-5-6",
    max_tokens=16000,
    betas=[
        "thinking-display-updates-2026-08-18",
        "mid-conversation-system-clear-at-2026-08-21",
    ],
    tools=tools,
    messages=messages,
    thinking={"type": "adaptive", "display": "updates"},
)
messages.append({"role": "assistant", "content": response.content})

spoke = False
results: list[BetaToolResultBlockParam] = []
for block in response.content:
    match block.type:
        case "text" if block.text:
            print(block.text)
            spoke = True
        case "thinking" if block.thinking:
            print(f"[update] {block.thinking}")
            spoke = True
        case "tool_use":
            path = str(block.input.get("path"))
            results.append(
                {
                    "type": "tool_result",
                    "tool_use_id": block.id,
                    "content": FILES.get(path, f"File not found: {path}"),
                    "is_error": path not in FILES,
                }
            )
```

**The call.** It goes through `client.beta.messages.create` with `claude-opus-5-6` and a `max_tokens` of 16000. The first name in `betas` turns on progress updates, which are `thinking` blocks with text. The second enables turn-scoped system messages, the ones with a `clear_at` field that the loop later uses for its reminder.

**The types.** The example annotates `tools` as `list[BetaToolParam]`, `messages` as `list[BetaMessageParam]` and `results` as `list[BetaToolResultBlockParam]`, all beta types from the SDK.

**The guards.** The conditions `if block.text` and `if block.thinking` matter because an empty block shows the user nothing. When neither guarded case matches, as in a response holding only tool calls, `spoke` is still `False` at the end and the step counts as silent.

**The tool branch.** The single tool, `read_file`, is declared with a `name`, a `description` and an `input_schema` that requires a string `path`. `FILES` is a dictionary from paths to contents. Each result is tied to its call by `block.id`, and a missing file sets `is_error` to true.